# Anatomy of a command: `spire-server entry create` for a Claude API workload

Before a workload can authenticate to the Claude API with a SPIRE-issued token under Workload Identity Federation, it needs a registration entry, which ties what SPIRE observes at runtime to a SPIFFE ID. Check first whether one exists. If so, record its SPIFFE ID and skip the command below.

```bash
spire-server entry create \
  -spiffeID spiffe://prod.example.com/ns/inference/sa/worker \
  -parentID spiffe://prod.example.com/spire/agent/k8s_psat/prod-cluster/NODE_UID \
  -selector k8s:ns:inference \
  -selector k8s:sa:worker
```

**`-spiffeID`** names the workload. Keep this value, because the Anthropic federation rule for the workload uses it in `subject_prefix`.

**`-parentID`** here is the agent ID that SPIRE generated automatically for a single node. Fill in `NODE_UID` from this lookup:

```bash
kubectl get node <node-name> -o jsonpath='{.metadata.uid}'
```

For an entry that should match pods wherever they run in the cluster, make a node alias the parent in place of the single agent ID.

**`-selector`** appears twice, once for the namespace (`inference`) and once for the Kubernetes service account (`worker`), the usual pair for a pod. Outside Kubernetes, host-level selectors take their place. `unix:uid:1000` picks out a process by user ID. `unix:path` is also available, but only when the agent's unix workload attestor configuration contains `discover_workload_path = true`.

**Skipping the command.** A cluster that runs spire-controller-manager can express the same registration declaratively with the `ClusterSPIFFEID` custom resource rather than calling `spire-server entry create` directly.